Fatima coordinates incidents for a grocery delivery service. Her team has a standing public channel for alerts, a stream of short-lived channels starting with `incident-`, and one private channel where the database group works. She wants Claude in all three kinds.

Claude Tag on-call, on the Team and Enterprise plans, has her choose during setup at `claude.ai/oncall` the Slack channels where Claude does its incident work. She can name channels directly, set a channel-name prefix so Claude joins matching public channels automatically, or do both. She picks the alerts channel by name and sets the prefix `incident-`.

A prefix never adds Claude to a private channel, so for the database channel she types this in that channel in Slack:

```
/invite @Claude
```

The same command adds Claude to a prefix-matching channel that it didn't join.